Mei is a front-end developer drawing chat bubbles for a shop's order-status agent on Claude Managed Agents. She must put customers on one side and the agent on the other, with a time beside each message.

The example response of the beta List Session Thread Events endpoint in the Claude API shows the fields she needs. One event from its `data` array looks like this:

```json
{
  "id": "sevt_011CZkZGPp1iBcp4kaQSihUm",
  "content": [
    {
      "text": "Where is my order #1234?",
      "type": "text"
    }
  ],
  "type": "user.message",
  "processed_at": "2026-03-15T10:00:00Z"
}
```

Each example event has an `id`, a `type`, a `content` array of blocks and a `processed_at` timestamp. The example's two types are `user.message` and `agent.message`, which tell Mei which side to use. The words sit in the `text` field of a block whose `type` is `text`.